The no-eval cost checklist is the route for reducing a Claude app's cost when there is no eval (a test that measures output quality) to check changes against. It works through seven levers in sequence: caching, input trim, agent-loop hygiene, output, batch, effort, and finally the model. The model comes last because swapping it is the riskiest change when quality cannot be measured.